A new analyst has joined Kenji's data team at a regional grocery chain. Kenji wants his internal onboarding tool to show who is already in the team's workspace within the company's Anthropic organization, and then to put the newcomer there too.

Workspace members are managed in the Anthropic TypeScript SDK through `client.organization.workspaces.members`. The `list` method sends GET /v1/organizations/workspaces/{workspace_id}/members and returns a `WorkspaceMembersPage`. The `add` method sends POST to that same path and returns a `WorkspaceMember`. In both calls the workspace ID is the first argument and a params object is the second. The method for putting someone in is called `add`, not `create`.

```ts
// WorkspaceMembersPage
const members = await client.organization.workspaces.members.list(workspaceID, { ...listParams });

// WorkspaceMember
const member = await client.organization.workspaces.members.add(workspaceID, { ...params });
```